**Mobile users lose signal seconds after sending a message. Can Resumable Messages pick that answer back up?**

Not if the drop happens during the turn's first request. Resumable Messages (beta on the Claude API) resumes a turn with a resumption token, and that token is delivered only when a response ends. A connection that breaks during the first request leaves you with no token, so the turn can't be resumed. Use the error recovery steps for streaming messages in that case.

A drop on a later, resuming request is different, because you already hold the token that it carried. If that response never arrives, send the request again with the same token. The API bills each retry that it serves, and server tools can run again.